**Q: First protocol I've ever drafted. I'm using the FDA Clinical Protocol Template from the anthropics/healthcare clinical-trial-protocol skill. Where do I get the product details for Study Intervention Description?**

Section 6.1.1 of that template asks you to describe the study intervention(s) and the control product, and it says the information can usually be obtained from a document that depends on the product's status:

- For an investigational drug or biologic, use the IB (Investigator's Brochure).
- For a licensed or approved drug or biologic, use the package insert, and for a licensed device, the device labeling.
- For an investigational device, use the proposed labeling and/or the material safety data sheet (MSDS).
- For a marketed device, use the final labeling.